**Can I switch on no-retention mode for my agent?**

*Is there a setting, per agent or per webhook endpoint, that makes Claude Managed Agents run with zero data retention? I can't find the toggle.*

What you're after isn't offered for this product. The zero data retention (ZDR) status of Claude Managed Agents is "Not eligible", and that status covers its webhooks, the beta feature that notifies your server of major state changes. Agent sessions are stateful resources, and their transcripts persist until you delete them.

Exactly one exception exists: self-hosted Managed Agents under Legacy ZDR. Both parts of that phrase have to be true. A deployment that isn't self-hosted, or one that isn't under Legacy ZDR, falls under "Not eligible".